The Getty Images MCP server combines licensing and downloading into one step inside Claude, according to its Claude marketplace listing. The user authenticates with their Getty Images account and then downloads a fully licensed file straight into their workflow, with no separate trip to gettyimages.com. An existing Premium Access subscription or Editorial Subscription permission is required.